**Knowing when to stop paging through Claude models**

A loop that collects every model from the beta Claude API endpoint `GET /v1/models` (List Models) needs a stopping condition. Each response carries a true-or-false flag for this purpose: true means additional results remain in the direction the client is paging, and false means none remain that way. The flag is named `has_more`. It sits beside `data`, `first_id` and `last_id` at the top level of the response body.